**The effort level is chosen and the prompts are reviewed. Is Claude Sonnet 5.6 ready for live users?**

Not yet. A team that has tried several effort levels on Claude Sonnet 5.6, picked one, measured what it costs, and reread its prompts still has one task left before real users reach the new model. The Messages API code has to be exercised away from production first. That task, testing in a development environment, closes the migration checklist whether the team is leaving a Sonnet model or a Haiku model.